An analyst who wants Claude to produce an earnings update, write an initiating coverage report, keep track of catalysts, or screen for new ideas is describing one plugin's scope. In Anthropic's open-source financial services collection for Claude, those four jobs belong to the equity research add-on. Install it after financial analysis, the core plugin whose shared tools and data connectors the add-ons depend on.